When high winds close a lift, a ski resort's concierge chatbot on Claude Opus 4.7 has to stop recommending those runs. Its workaround throws away the stored conversation and reassembles it from the top with revised instructions.

On Claude Fable 5.2, code from Claude Opus 4.7 or earlier that rebuilds the history to update instructions should send a mid-conversation system message instead. That message delivers the new instruction ("the summit lift is closed") partway through the chat, and the earlier turns stay as they were. This fits Claude Fable 5.2, where editing earlier turns invalidates thinking blocks and the history should be kept append-only.

One more step belongs to the Claude Opus 4.7 or earlier group: if the chatbot's requests send any context-window beta header, remove it.